**A plugin that loads on Windows but loses a path elsewhere**

Windows-style separators explain why a Claude Code plugin can load on Windows and have a component path refused on macOS or Linux. A path like `./commands\deploy.md` never leaves the plugin directory, but a single backslash anywhere in it is enough for rejection on those platforms, where it isn't resolved reliably. Declaring it as `./commands/deploy.md`, with forward slashes, resolves the problem. Claude Code reports the rejection as "path escapes plugin directory" and notes that the path contains a backslash.